**Self-test: read-only routes that only an Admin can call**

`roles/claude.viewer` in Claude Models on Google Cloud (Anthropic managed) holds every `get` and `list` permission on workspace resources. Other permissions are checked on the Anthropic organization. Mark each statement true or false, considering only the three predefined roles (Viewer, `roles/claude.user` and `roles/claude.admin`).

1. A Viewer can call `GET /v1/organizations/external_keys`.
2. A User can read `GET /v1/organizations/analytics/cost`.
3. The compliance permissions apply to one workspace at a time.
4. `complianceReviewItems.get` exposes message content.
5. Reads of Safety Cases are logged without any setup.

**Answers**

1. False. The five `externalKeys` permissions (`create`, `get`, `list`, `update` and `delete`) manage the organization's encryption key registrations, and only Admin includes them, even the two read-only ones.
2. False. That route needs `costAnalytics.list`. Like `usageAnalytics.list`, which covers `GET /v1/organizations/usage_report/messages` and `GET /v1/organizations/analytics/usage`, it is found in Admin alone.
3. False. They authorize the Safety Cases API for every workspace in the organization. The set is `complianceReviewCases.get`, `complianceReviewCases.list`, `complianceReviewCases.update`, `complianceReviewNotices.list` and `complianceReviewItems.get`, and neither User nor Viewer has any of them.
4. True. It authorizes `GET /v1/compliance/review/items/{id}`, which reads the prompts and responses of flagged messages from any workspace in the organization.
5. False. Google Cloud records the compliance read routes in Data Access logs, which stay off until someone turns them on. The `respond` route goes to Admin Activity audit logs instead.